**Q: If I ask the enterprise-search plugin about a past decision versus a company policy, does it look in different places first?**

Yes. The search-strategy skill in Anthropic's enterprise-search plugin (anthropics/knowledge-work-plugins on GitHub) sets priorities according to the type of question.

A Decision query, like "What did we decide about X?", prioritizes conversations in chat and email and looks for conclusion signals. A Factual query, like "What's our policy on X?", prioritizes the wiki and official docs, then turns to confirmatory conversations.

Two other types have their own priorities. Status queries, such as "What's the status of Project Y?", favor recent activity, task trackers and status updates. Document queries, such as "Where's the spec for Z?", favor Drive, the wiki and shared docs.